**Design note: quality controls for Claude-generated lease summaries**

**Context.** The planned service summarizes lease documents through the Claude API. An error in a legal summary could lead to liability for the organization or its clients, so the design measures summary quality and labels the output. Legal experts write reference summaries for a set of test documents, and two of the three measures below compare against them.

**Coverage measure: ROUGE.** ROUGE scores the overlap between a generated summary and the expert-created reference. Since recall is its main focus, the design uses it to watch content coverage as the prompt changes.

**Meaning measure: contextual embedding similarity.** A summary can express the reference's point in different language. To account for that, the service creates an embedding, a vector that represents a text, for both the generated and the reference summary, and computes their similarity. Cosine similarity, which is often used for this purpose, is the chosen calculation. Higher values indicate that semantic meaning and context carried over despite changes in wording.

**Rubric measure: LLM-based grading.** Here an LLM such as Claude acts as the grader and scores each summary against a rubric. The rubric can be tailored to specific needs, and this design starts with three factors: accuracy, completeness and coherence.

**Notice to readers.** Alongside these measures, the deployed service shows a disclaimer with its summaries. The notice states two things: AI generated the summary, and a legal professional should review it.